# Looking up one organization member with the Claude API

An organization on the Claude API has members, and each member is identified by a user ID. When you already hold that ID and want the record for that one person, the endpoint to call is Get User: `GET /v1/organizations/users/{user_id}`. It retrieves a single member of the organization.

The request is small. Its only path parameter is `user_id`, a string holding the ID of the User you want. The ID goes directly into the URL in place of `{user_id}`, so a lookup for the member whose ID is `user_01WxYzAbCdEfGhJkMnPqRsTu` is sent to this path:

```
GET /v1/organizations/users/user_01WxYzAbCdEfGhJkMnPqRsTu
```

What comes back is an `OrganizationUser` object, which is the Claude API's name for the record that describes the member. An example of a successful (200) response shows six fields: `id`, `added_at`, `email`, `name`, `role` and `type`. In that example, the `id` field holds the user ID, `name` holds "Jane Doe" and `email` holds "user@example.com".

A useful way to remember the endpoint is as a translation from an identifier into a person. An ID such as `user_01WxYzAbCdEfGhJkMnPqRsTu` says little to a human reader, while the example `OrganizationUser` that Get User returns pairs the ID with a name, an email address and a role.